**The science progression step in `k12-lesson-differentiation`**

Progression is the third step of the science call sequence in `k12-lesson-differentiation`, a skill in anthropics/k12-teacher-skills. Working from the lesson materials or Learning Commons Knowledge Graph data, Claude must identify two items. One is the prior-grade Performance Expectation (PE) or DCI (disciplinary core idea) element that the below-level scaffold should route students up from. The other is the forward PE that the above-level extension should preview. Both are to be named verbatim, and the skill treats omitting either one as a critical failure.